# Design note: how the MCP Inspector stores secrets in a container

No OS keychain exists inside a container, so the MCP Inspector running in Docker selects its secret store according to whether a volume is mounted on `/home/node/.mcp-inspector`.

When no volume is there, secrets are held in memory. They last for the session and do not survive a restart. When the volume is present, secrets are written to `secrets.json` on it, with file mode `0600`, and they persist across restarts. That file is plaintext unless the Inspector has a key.

Mount the directory, not the file. A bind mount of the secrets file alone should be avoided for two reasons: it is not recognized as durable, and a file mounted that way cannot be replaced atomically.

Two variables can carry the key. `MCP_INSPECTOR_SECRET_KEY_FILE` names a file that contains it and is the one to use in Docker. `MCP_INSPECTOR_SECRET_KEY` holds the key itself, where `docker inspect` or `docker exec` can reveal it.

A faulty key setup does not lead to a plaintext fallback. The Inspector declines to read or write the secrets file in any of these cases:

- The key file is missing.
- The key file is unreadable.
- The key file is empty.
- Both key variables are set.

The refusal is reported in two places, the log and the footer of the settings dialogs, each giving the reason.